A staff engineer reviews every playbook change like code. Before adopting a weekly check for stale playbooks, she wants to know whether Claude would rewrite them when it finds a problem.

Under the `handoff` skill in Anthropic's On-Call Kit, each flag from the weekly Drift check arrives "as a proposal, never an edit", following the kit's rule 9. The Drift check looks for things such as failed tool bindings in `STACK.md` and infrastructure that changed under the playbooks. A proposal takes one of these forms: "re-run Discover for this binding," a reference-file amendment PR, or "re-run the replay against post-change incidents", the last tied to the re-validation triggers in `eval/replay.md`.

An amendment would therefore reach her as a pull request. When a quiet week shows no drift, the handoff gives it one line: "no drift detected."